To register an end customer from a shell against api.anthropic.com, a developer places the API key after the word `Bearer` in the `Authorization` header, declares a JSON content type, and sets `anthropic-version` to `2026-10-21`. Sending a JSON body with those headers to `/v1/user_profiles` invokes Create User Profile, the direct Claude API's beta endpoint that returns an ID for the customer.

```bash
curl https://api.anthropic.com/v1/user_profiles \
    -H "Authorization: Bearer $ANTHROPIC_API_KEY" \
    -H 'anthropic-version: 2026-10-21' \
    -H 'Content-Type: application/json' \
    -d '{"external_user_details": {"reference_id": "user_12345"}, "metadata": {}, "name": "Example User"}'
```